`reply_mode`, the Claude Tag setting for how Claude takes part in a Slack channel, can be changed once stored but never cleared. Null sent to a channel that stores no reply mode changes nothing, and null sent to a channel that stores one is refused. A caller that wants Claude's default behavior sends `automatic`. On the Anthropic Terraform provider's `anthropic_beta_claude_tag_slack_channel` resource, `reply_mode` keeps its current value when `settings` leaves it out.